`GET /v1/organizations/plugins/{plugin_id}/installation_settings` lists the installation settings held by an organization-owned plugin in the Claude Enterprise Plugins API, ordered by `created_at` descending. Results include each group's setting and the plugin's own organization-wide setting, which is absent while the plugin inherits its marketplace's default. The `target_type` filter accepts `organization` or `rbac_group`. The scope needed is `read:plugins`. The Python SDK fetches further pages automatically:

```python
client = anthropic.Anthropic()

settings = client.organization.plugins.installation_settings.list(
    "plugin_01Hq3vX8kZcN2mB7pR4tY9wL"
)

for setting in settings:
    print(f"{setting.plugin_id}: {setting.installation_preference}")
```